A yacht charter broker complains about one odd itinerary that a trip-planning tool produced last week. While investigating, the developer also wants to see whether that single call to Claude was tied to the broker's account at Anthropic.

The Logs page in the Claude Console (https://platform.claude.com/messages/logs) answers this for the Claude API. Open the request, and if it carried a user profile ID, the `uprof_` value that attributes traffic to an end customer, the page shows it as **User profile**.

Coverage has limits. The page lists Messages API requests from the last 30 days. Batch requests are left out, and so are Claude Code, Claude Agent SDK and Claude Managed Agents requests. Last week's itinerary came from a direct Messages call, so it qualifies, while one from two months ago would not.